`computer_20251124` is a computer use tool version that works with Claude Opus 4.8 on Claude Platform. It is one of two identifiers through which the model supports computer use, the capability of operating a computer with images sent to the model. The other is `computer_toolset_20260801`, which is a toolset. Tasks inside webpages have a separate option on Claude Opus 4.8, the browser use tool, identified as `browser_toolset_20260801`.